"Can our agent get better from what people tell it, without retraining a model?" asks an engineer who maintains an internal review bot. ABC Legal's self-improving loop on Claude Managed Agents, described in Anthropic's August 17, 2026 customer story, does this with three agents on three schedules.

1. The Initial Agent does the work, usually in real time as a job comes in or a document comes back, and it records an audit trail of each action.
2. The Harvester runs hourly or daily and gathers human feedback from Slack. Each thread reply or emoji reaction becomes a labeled data point.
3. The Tuner runs weekly, looks across everything at once, and proposes a change to the prompt or config as a pull request.

The model's weights are never the target. The Tuner only drafts, and a human reviews and merges the pull request.